**Run the old prompt first, then adjust by symptom**

A production prompt tuned for Claude Fable 5 can go to Claude Fable 5.1 as it stands and should perform well. Edits become relevant when a specific behavior shows up, for example little text between tool calls or whole files rewritten for small changes. Only a handful of such differences exist, and each has a matching prompting pattern. Anthropic's set of patterns covers Claude Fable 5.1 along with Claude Mythos 5.1.